**Q: I assumed `docker restart` was the quick way to get a fresh computer-use-demo container, but now I'm seeing `tint2: could not open display`. Isn't restarting supposed to work?**

For this image it doesn't. The `verify` skill in the computer-use-demo directory of Anthropic's claude-quickstarts repository warns that `docker restart` fails on a stale X lock, and `tint2: could not open display` is the error it produces. Recreate the container instead. With the skill's container name and image tag, that means removing it and running it again:

```sh
docker rm -f cu-verify 2>/dev/null
docker run -d --name cu-verify \
  -e ANTHROPIC_API_KEY=$ANTHROPIC_API_KEY -e WIDTH=1024 -e HEIGHT=768 \
  -p 18501:8501 -p 18080:8080 -p 16080:6080 computer-use-demo:verify
```